**Can I switch off a Claude Managed Agents session's budget for a while, let it finish a big step, then put the cap back?**

Switching it off works, but putting it back doesn't. You remove a session budget by updating the session with `budget: null`. The resulting `session.updated` event carries `budget: null` too, and there is no separate flag announcing the removal. That step is one-way: once removed, a budget can never be re-added to that session. If you want room for the big step and a ceiling afterwards, change the cap instead. Any new amount is allowed as long as it is strictly greater than the list cost, priced at public rates, that the session has consumed.